**Q: We pin an older release of the `anthropic` Python package. What's the minimum version for the Managed Agents features like effort and streaming a subagent's thread?**

The floor is `anthropic>=0.118.0`. That requirement applies to three Claude Managed Agents calls in the Anthropic Python SDK: `initial_events` on `sessions.create` (starting a session's work as it is created), `event_deltas` on thread streams (previewing a subagent's text live), and `model.effort` (setting how hard Claude works per agent). All three also need the beta header `managed-agents-2026-04-01`. The Claude Cookbook notebook that demonstrates them, published July 15, 2026, installs a newer release that meets the requirement:

```python
%pip install -qU "anthropic>=2.0.0" python-dotenv
```